Dana Whitfield runs desktop support for a state records office. She installed Claude Desktop on a spare laptop and typed in only the domain her agency uses for Claude for Government, assuming the app would work out the rest of the address.

Claude Desktop does not fill in a missing path; whatever is typed is what the app uses. The setting that tells the app where to reach Claude for Government is named `bootstrapUrl`, and its value has two parts: the agency's Claude for Government host and a fixed path after it.

```text
https://<claude-for-government-host>/gateway-api/user/bootstrap
```

Dana replaces the placeholder with her agency's host and keeps `/gateway-api/user/bootstrap` on the end. The complete string, path included, is the bootstrap address.